# Rewrite clinic: fixing the first reply to a slow crawl on the Claude API

A research agent uses async tools on the Claude API, with a model that supports them. Its custom tool `crawl_site` takes minutes. A call to a custom tool becomes async when its first `tool_result` has `"status": "running"`, called a running result. Nothing in the tool definition is involved, and other calls from the same response are answered in the same message.

**Draft**

```json
{
  "type": "tool_result",
  "tool_use_id": "toolu_01",
  "content": "Crawl OK. Home page says: 'Welcome to our store! Free shipping on...'",
  "status": "running"
}
```

The draft has four faults. "Crawl OK" sounds like a final outcome, which can lead Claude to consider the call finished. The quoted page is text from outside the application's control, which doesn't belong in the first running result. Nothing says that work continues. No ID names the job, although the agent also has a `cancel_crawl` tool that accepts one, so Claude needs it.

**Revision**

```json
{
  "type": "tool_result",
  "tool_use_id": "toolu_01",
  "content": "Started job 7. The crawl is still running.",
  "status": "running"
}
```

The revision is short. The crawl's findings move to late results, which are the results sent afterward for the same call. This agent often crawls several sites at once, so each late result restates its ID, as in `Job 7: 412 pages crawled.` Repeating it can help Claude match the output to the right call.

**Should every crawl get this reply?** That is the application's choice, made call by call. It could send a running result for every `crawl_site` call. It could send one only when a crawl is unfinished after a few seconds, so that tiny sites get an ordinary result. Or it could add its own input, such as `run_in_background`, and let Claude decide.